# Lab Exercise: Inspecting Everything in One Claude Opus 5.6 Response

The goal is to send one cached, adaptive-thinking request with the Anthropic Python SDK and then examine both its content and its token usage.

```python
import anthropic

client = anthropic.Anthropic()
response = client.messages.create(
    model="claude-opus-5-6",
    max_tokens=16000,
    cache_control={"type": "ephemeral"},
    thinking={"type": "adaptive", "display": "summarized"},
    output_config={"effort": "high"},  # low | medium | high | xhigh | max
    system="You are an expert on this large document...",
    messages=[{"role": "user", "content": "List the open questions."}],
)

for block in response.content:
    if block.type == "thinking":
        print("reasoning:", block.thinking)
    elif block.type == "text":
        print("answer:", block.text)

print(response.usage.cache_creation_input_tokens)
print(response.usage.cache_read_input_tokens)
print(response.usage.input_tokens)
```

**Step 1.** Replace the system text with a large document and run the script. The loop sorts blocks by type: reasoning lives in `block.thinking`, and the answer lives in `block.text`.

**Step 2.** Delete `"display": "summarized"` and rerun. The reasoning prints as empty text, since omitted display is the default on Opus 4.7+ (which includes Claude Opus 5.6), Sonnet 5+, Fable 5/5.1/5.2 and Mythos 5/5.1/5.2.

**Step 3.** Send the identical request several times and compare the three usage numbers. The first counts cache writes, which cost about 1.25x. The second counts cache reads, whose lower price varies by model. The third counts uncached tokens at full cost.

**Step 4.** Insert `datetime.now()` at the start of the system prompt and repeat. The read count stays at zero, because the prefix now changes on each call. A UUID in the system prompt, unsorted `json.dumps()` output or a varying tool set invalidates the cache in the same silent way.